Wei is building an internal dashboard for a design agency that shows each automated account's standing in a workspace, and he needs to know what fields to parse.

Get Service Account Workspace Member, in the Claude API's beta organization API (`GET /v1/organizations/workspaces/{workspace_id}/service_accounts/{service_account_id}`), returns a `BetaServiceAccountWorkspaceMember` object. An example 200 response:

```json
{
  "created_by_actor_id": "created_by_actor_id",
  "implicit": true,
  "service_account_id": "service_account_id",
  "type": "service_account_workspace_member",
  "workspace_id": "workspace_id",
  "workspace_role": "workspace_admin"
}
```

The example has six fields. `workspace_id` and `service_account_id` identify the pair, `workspace_role` is the account's role in that workspace, and `type` reads `"service_account_workspace_member"`. `implicit` is `true` for the default workspace's implicit membership, returned when no explicit one exists. `created_by_actor_id` is also present. Wei's backend must call it with an `org:admin` OAuth access token, because Admin API keys are not accepted.